# Questions and answers on what a board-minutes draft records

These answers describe the board-minutes skill in the corporate-legal plugin of Anthropic's claude-for-legal repository. Its standard structure is meant to be adapted to the user's house format.

**What goes in the opening?**
The opening names the chair who called the meeting to order and the time, states whether proper notice was given or waived, confirms quorum as N of M directors present, and names the secretary.

**Who is listed as attending?**
Directors present come first, then directors absent, if any. Management, outside counsel and guests appear with their roles under "also present."

**Where does a waiver of notice go?**
It is attached as an exhibit if applicable. The skill counts waivers among the common exhibits, along with management presentations, financial statements, valuation reports, legal opinions and consents. Exhibits are numbered in order of appearance as Exhibit A, B, C.

**Are people named under agenda items?**
Each item names the person who presented, reported on or led a discussion of the topic, and a discussion summary follows.

**Are directors quoted in that summary?**
In long-form narrative minutes, individuals are not quoted unless the specific attribution matters legally. That format summarises the questions raised, the information presented and the factors the board considered. Action minutes note only what was presented and what action was taken, with no discussion content beyond "the board discussed the matter."

**How is a vote recorded?**
When a resolution follows, the template reads "Upon motion duly made and seconded, the following resolution was adopted" and then gives either a unanimous vote or the numbers for, against and abstaining. The resolution text follows in house language.